Claude Tag, the Slack-based AI agent used at Carvana, was becoming a foundation for work beyond triage at the time of Anthropic's case study of the online car retailer. Half a dozen teams inside Carvana were then building multiplayer flows on top of it. In these collaborative flows, product managers and engineers move together from a bug or an idea to a shipped solution.